**Why a device can stop using the Enterprise Admin Console after a profile edit**

A Claude Desktop device on the Enterprise Admin Console can stop using the console after an administrator edits a managed profile that held only app-behavior keys. The profile has then become the entire configuration for the device. This happens when `disableDeploymentModeChooser` is `true`, or when `deploymentMode` is `3p` or `1p`. Adding `forceLoginOrgUUID` to such a profile also alters which settings apply, so review the effect before deploying any of the three keys.